The signature of `client.Beta.Sessions.Events.StreamEvents` has three inputs and one output. In the Anthropic Go SDK (beta) it takes a context, the Claude Managed Agents session ID and `anthropic.BetaSessionEventStreamParams{}`, and it returns a single server-sent events (SSE) stream value with no accompanying error. Errors are read from `stream.Err()` once the `stream.Next()` loop ends. `Events.Send` differs: it returns an error to check at the call.

```go
stream := client.Beta.Sessions.Events.StreamEvents(ctx, session.ID, anthropic.BetaSessionEventStreamParams{})
defer stream.Close()
for stream.Next() { /* ... */ }
if err := stream.Err(); err != nil {
    panic(err)
}
```